Support for Signing in with Claude, where users register and log in with their Claude account, starts with setting up the product's OAuth app for sign-in. The developer then lets people sign up from the developer's connector or sign in from the product itself. Opening the app to any Claude user takes one more step: publishing it for review. The feature runs on Claude Platform OAuth, which is in beta.